**`subject_prefix` separates apps that share an issuer**

`subject_prefix` in an Anthropic federation rule matches the `sub` claim of an Okta token, which for a service app is its Client ID. It matters because all service apps under one Okta authorization server have the same issuer, so the issuer cannot tell them apart. In Workload Identity Federation for the Claude API, a rule that omits `subject_prefix` matches every service app on that server. Any team able to register such an app could then obtain a federated Anthropic token.